A session share can be created, accessed and revoked, and the Claude Compliance API gives each of those events its own entry in the activity feed (`GET /v1/compliance/activities`). Every one of these entries can carry a `share_id` string, though the field may be absent or null. Creation appears as `session_share_created`, access appears as `session_share_accessed`, and revocation appears as `session_share_revoked`. The `activity_types[]` query parameter narrows the feed to a type, as in this request for access events:

```
GET /v1/compliance/activities?activity_types[]=session_share_accessed
```